**Mapping standard Python types to beta types in a Claude async tools loop**

A loop that defers slow tool results normally imports its annotations from `anthropic.types`. After it adopts a beta feature and calls `client.beta.messages.create`, each annotation gains a `Beta` prefix and the import moves to `anthropic.types.beta`. Async tools alone don't require this move.

| With `client.messages.create` | With `client.beta.messages.create` |
| --- | --- |
| `ToolUnionParam` | `BetaToolUnionParam` |
| `MessageParam` | `BetaMessageParam` |
| `ToolResultBlockParam` | `BetaToolResultBlockParam` |
| `ContentBlock` | `BetaContentBlock` |